**Q: Our team does grading audits, so I'm curious. When Claude and the humans disagreed in Prosper Global's 20-case test, did that shake their confidence?**

It had the opposite effect, by Nayid Orozco's account. Orozco, AI Solutions and Delivery Manager at Prosper Global, said of the severity-grading test for CARM, the organization's Community Accountability Reporting Mechanism: "The most useful part was the disagreements." Claude had agreed with the original human grades about 75% of the time across 20 real cases. Some of the mismatches traced to genuine ambiguity in the rubric, and a few prompted the team to look again at whether the original human grade was right. Orozco said the exercise gave the team a baseline for automated grading and worked as an audit of its own consistency. It built confidence to continue, he said, because the divergences were "explainable and instructive, not random."